**I've never used the Articulate plugin for Claude. I assumed I just type a subject and a finished course comes back in the chat. Is that how it works?**

Not quite. The Articulate plugin for Claude, which connects Claude to Articulate, works in stages. First you describe the training you are creating, and the description covers more than the subject: it includes the topic, the goals, who the training is for, and how in-depth it should be. An outline is then created for you in Articulate. You open that outline there and review it, and after that you generate the full content for your interactive training. So the first thing you get is an outline to check, and the full content comes after that review.